Rafael leaves Claude Code working through a long migration in auto mode, which runs a safety check on actions. He comes back to find a step skipped and the line `Not run · auto mode's check had no usable answer`. He assumes he misconfigured something and is unsure where to start reading.

Failures of the auto mode safety check are classed as server errors in the Claude Code error reference. These messages belong to that group:

- `<model> is temporarily unavailable, so auto mode cannot determine the safety of...`
- `Auto mode could not evaluate this action and is blocking it for safety`
- `Not run · auto mode's check had no usable answer`
- `The action didn't run because the conversation is too long for auto mode's safety check`

Rafael finds the meaning and recovery for his message under Server errors.